**If I pass `columnWidths` to a `Table` in the `docx` library, I can skip setting a width on each cell, correct?**

That's mistaken, going by the docx skill tutorial (docx-js.md) in the resume-generator demo of the anthropics/claude-agent-sdk-demos repository. It says to use both: a `columnWidths: [width1, width2, ...]` array on the `Table`, and `width: { size: X, type: WidthType.DXA }` on every `TableCell`. DXA is the unit, twentieths of a point. In the tutorial's two-column example the same 4680 appears in both places:

```javascript
// on the Table
columnWidths: [4680, 4680],

// on each TableCell
width: { size: 4680, type: WidthType.DXA },
```

The tutorial labels the table-level array critical and repeats the comment "ALSO set width on each cell" on all four cells of its example.